**Q: What is the copilot-kit-ag-ui example in Anthropic's quickstarts repo, and how do its parts talk to each other?**

A: It is a finance assistant chat app, found at `managed-agents/copilot-kit-ag-ui` in the anthropics/claude-quickstarts GitHub repository. The app connects a Claude Managed Agent, whose loop and container Anthropic hosts, to CopilotKit's self-hosted runtime over the AG-UI protocol.

There are three tiers. A browser app built with Vite and React calls the runtime API on an Express server. That server sends `user.message` events to a Managed Agents session at Anthropic. The session answers over SSE (server-sent events) with live previews, and the server relays the output to the browser as AG-UI events, which the chat renders.